A researcher's note-taking tool tries to pick up a conversation with Claude by pointing at the last reply it recorded. The API answers that there is nothing to continue from, and she needs to get the discussion going again.

The tool was continuing a Thread, a conversation in the Claude Messages API that a request extends by naming an earlier response in `previous_message_id`. The error code it received is `thread_not_found`, with HTTP status 404. It means that no usable Thread state was found for that `previous_message_id`.

The way out is to start a new Thread. Her tool replays the full conversation, sending all the messages again, and includes this field in the request:

```
thread: {"type": "create"}
```